Pasteapp is a plugin listed in the Claude marketplace. It works as a local MCP server bridge for Paste, connecting AI tools to a user's Mac clipboard history and pinboards. The listing names Claude Desktop, Claude Code, Cursor and Codex among the tools that gain this access, and it extends the description to other AI tools as well.